A freelance journalist researching a story notices that long PDFs are eating through her Claude usage limit, and she has three more links and a scanned letter still to read. She isn't sure which of these jobs a PDF plugin is meant to handle.

The pdf-token-saver component of the PDF Token Saver plugin, listed in the Claude marketplace, describes its purpose directly. It is for summarizing a PDF link, reading a paper or report, answering a question about a PDF, or saving tokens (the units of text that Claude processes) when PDFs use up the usage limit. Its description adds, "Use for every link to a PDF, one or several, and to read an attached scan." Her three links fall under that instruction, whether pasted singly or together, and so does the scanned letter once she attaches it.